The Claude Platform on AWS offered three models when it became generally available on May 11, 2026: Claude Opus 4.7, Sonnet 4.6 and Haiku 4.5. Anthropic said that new models would ship on the Claude Platform on AWS as they launch, so that list reflects the lineup on the announcement date.